The cold-start interview of legal-builder-hub, in Anthropic's anthropics/claude-for-legal repository, states its purpose in a few lines. It calls the plugin "the app store" and calls itself the onboarding recommendation engine, which asks what the user does, recommends a starter pack and installs what the user picks. It also contrasts itself with the other cold-starts on length: "Unlike the other cold-starts, this one is short. Five questions, a recommendation, done."